Speech engineer Leila is designing a transcription pipeline for panel discussions held on Zoom. She must know what form the sound and pictures will arrive in, and whether each panelist's voice can be captured separately.

According to the meeting-sdk/linux skill in the partner-built Zoom plugin (anthropics/knowledge-work-plugins on GitHub), the Zoom Meeting SDK for Linux, a C++ library for headless meeting bots, captures two kinds of raw media:

- **Raw audio** is in PCM format at 32kHz, and it can be captured either mixed or per user.
- **Raw video** frames are in YUV420 format, in a contiguous planar layout.

Leila can therefore choose per-user audio for the individual panelists or mixed audio for the panel as a whole, and she designs her pipeline's input around 32kHz PCM. The bot has to call `StartRawRecording()` before this raw data becomes accessible.